**Worked example: picking Specialized Agents for a web application**

Suppose a developer has the claude-code-setup plugin for Claude Code and asks, "recommend automations for this project". The plugin's claude-automation-recommender skill analyzes files without modifying them and recommends the top one or two automations in each category. One category is subagents, meaning specialized Claude instances that run in parallel. The project has a React frontend with a `components/` directory, Express routes with no documentation, an ORM, and users who report slowness. Three templates in `subagent-templates.md` are candidates.

*The routes.* Express routes count as REST endpoints, and undocumented routes are a second signal for api-documenter. FastAPI paths, `.graphql` files, or an `openapi.yaml` or `swagger.json` would also qualify. This template generates OpenAPI specs and endpoint documentation on sonnet, with Read, Write, Grep and Glob.

*The slowness.* ORM usage indicates database queries, the API endpoints indicate high-traffic code, and the user reports are performance complaints, so performance-analyzer matches. Raw SQL, hot paths, nested loops and recursion are its other signals. It looks for N+1 queries, O(n²) algorithms and memory leaks on sonnet, with Read, Grep, Glob and Bash.

*The frontend.* React (or Vue or Angular), the `components/` directory and a user-facing UI each point to ui-reviewer, which does frontend accessibility and UX review. It aims to catch accessibility issues, UX problems and responsive design gaps on sonnet, with Read, Grep and Glob.

Whichever agents the developer adopts, each is defined in its own Markdown file in `.claude/agents/`, following the pattern of the reference's examples `code-reviewer.md`, `security-reviewer.md` and `test-writer.md`.